**The checkout weather routine in oncall-kit**

Anthropic's GitHub repository anthropics/oncall-kit includes a fictional example artifact, `examples/run1-webshop/weather-week.md`. It is an excerpted cycle log covering one week of a checkout "weather" routine at a made-up web shop, and it shows how the routine chooses between posting a status update to the on-call channel and staying silent.

The routine condenses system health into a single mood, such as `sunny`, `partly_cloudy` or `overcast`. The tiers behind those moods come from the tier table in `ONCALL.md`. A full cycle computes the mood and checks the routine's gates, which are the conditions that cause a post. When no gate fires, the routine skips, because what the channel already shows is still current.

Full cycles do not run at every firing. The routine fires every 10 minutes, while a cadence guard targets one full cycle every 60 minutes in quiet periods and every 20 minutes while an incident is open. A firing that arrives before the target gap has passed exits early. The first two lines of the log show both kinds of silence:

```
Tue 13:10  full cycle · sunny · no gate fired · skip ("channel picture current")
Tue 13:40  cadence guard: quiet, target 60m, last full cycle 30m ago · early-exit
```

At 13:10 the routine ran the whole cycle and found nothing to say. At 13:40 it stopped before the cycle, since only 30 of the 60 minutes had elapsed.

The fictional week ends with six posts despite a live incident. Each skip is logged with its reason, and each judgment the routine made (the improvement hold, the data-gap floor and the backlog discount) left a flag in the stored report, which makes the quiet periods auditable.